**Over the years our orgs have been enrolled in a few special Anthropic access programs, and honestly I've lost track of which. Could any of them get in the way of Enterprise Frontier Safeguards?**

Yes, some could. Enterprise Frontier Safeguards (EFS, in beta) can't be combined with certain Anthropic access programs. Gather the list of programs that your organizations use and share it with your Anthropic account team or Anthropic support. Include all your organizations, not just the one where you plan to set up EFS on Claude Platform on AWS.

One combination is known to work: you can use EFS together with the Cyber Verification Program. Don't assume the same for any other program without raising it with your account team or support.